The wish list for a craft brewery's production assistant has four lines: the brewmaster confirms every batch change, each step is logged in the brewery's own format, some tool calls run only under certain conditions, and the slow fermentation forecast replies immediately while it keeps working.

On the Claude Messages API, the usual default for an agent with custom tools is the SDK tool runner (beta), which automates the cycle of calling the API, running tools and returning results. Each line on this list is an exception to that default.

The first three are human-in-the-loop approval, custom logging and conditional execution, which call for the manual agentic loop, where the developer writes the cycle by hand. The fourth is an async tool: a slow call answered right away with `status: "running"`. The tool runner doesn't support async tools, so that loop must be hand-written too.